**HTTP-based Kotlin MCP servers and standard output**

An HTTP-based Model Context Protocol (MCP) server written in Kotlin may log to standard output (stdout). Output sent there does not interfere with the HTTP responses that the server returns, so this kind of logging is fine. The ban on writing to stdout concerns STDIO-based servers, where such writes, including Kotlin's `println()`, corrupt the JSON-RPC messages and break the server.